**Q: Can Claude remember which platform is a household's book of record so the rebalance review stops asking?**

Only if you save the preference yourself. Under the portfolio-rebalance-review skill in Anthropic's Claude for Financial Advisors plugin, once you name the book of record, Claude's reply opens, before any call to that platform, with text to paste into Settings → General → Instructions for Claude:

> For the [household] household, treat [system] as the book of record for portfolio holdings and performance. Don't ask me to choose again for this household.

The skill states that Claude can't write those settings, so it must never offer to save the text itself or say that it has. The review then continues in the platform you named only.